**Why are streamed tool arguments from Claude broken JSON?**

*Without streaming, `tool_use.input` was a nice object. With streaming on the Messages API I get strings with unclosed quotes. Bug?*

It's by design. A `tool_use` block is the content block in which Claude calls a tool, and its streaming deltas are updates to the block's `input` field. They have type `input_json_delta` and carry a `partial_json` string:

```sse
event: content_block_delta
data: {"type": "content_block_delta","index": 1,"delta": {"type": "input_json_delta","partial_json": "{\"location\": \"San Fra"}}}
```

The API sends partial JSON strings to support maximum granularity, so a single piece like this one need not be valid JSON alone. The strings are only the streaming form: the final `tool_use.input` is always an object.